**Q: How does the Sales Pipeline for GoHighLevel plugin produce a sales forecast, and what data goes into it?**

Forecasting is handled by the `forecast-sales` skill in this MakeBox plugin for Claude. Its description says that it estimates which GoHighLevel deals may close in a period and for how much. The estimate draws on three things recorded in the CRM: the values, the dates and the chances. The skill also compares its estimate with what was won. It is meant to be used when someone asks for a sales forecast, and the result concerns deals that "may close," so it is an estimate and not a list of certain sales.